Every box is ticked for the test set behind a dog-training advice app on the Claude API. The duplicate count is low, no fields are missing, and an automated review of a sample came back clean. The founder, a trainer herself, has never opened the raw file and assumes there is no need.

Anthropic's eval health checklist recommends that she open it. Its tier 2 step is a close read of twenty to fifty sampled cases, and it adds that the eval's owner should read a handful personally as well. A second pair of human eyes on raw cases catches things that no checklist does.

The effort is small. She picks several cases and reads each prompt and reference answer exactly as stored, in addition to the scripted checks and the sampled read, which stay in place.